Delete Connector Request Block, the Claude API endpoint that removes an organization's block on requests for one directory connector, accepts an Admin API key with the `write:connector_requests` scope as its credential. A curl request passes the key in this header:

```bash
-H "Authorization: Bearer $ANTHROPIC_API_KEY"
```

The endpoint is `DELETE /v1/organizations/connector_request_blocks/{directory_connector_id}`, and it is part of the beta Connectors API, which is limited to Claude Enterprise organizations and unavailable where HIPAA readiness is enabled.